# Troubleshooting: wrong MCP tool list in a self-hosted Claude Code session

These entries apply to Claude Code cloud sessions executed by your own runner process in a self-hosted environment (public beta, Team and Enterprise plans).

**A server's tools are missing on the first turn but present afterward.** The server missed one of two short waits, one at session startup and one at the first turn. Its tools arrive later on their own. For a stdio server, the first turn waits at most 2 seconds after the message arrives. To change that duration, set `CLAUDE_CODE_MCP_STARTUP_WAIT_MS` in the runner's environment (Claude Code v2.1.274 or later). The variable doesn't alter which servers are waited for, and time spent waiting slows the first reply.

**The tools never appear, even on later turns.** Check whether the server reached the session at all. A server added with `claude mcp add` needs `--scope user`, and the runner reads host config only once at startup, so a bare-process runner needs a restart. The runner also drops an entry whose `type` it doesn't recognize and logs a startup warning.

**Repository tools appear although `claude-code-remote` is blocked.** Claude Code Remote is the MCP server that Anthropic's control plane attaches to cloud sessions. Blocking it with a `managed-mcp.json` file, the `disableSideloadFlags` setting, or an `allowedMcpServers` list still lets new sessions load repository tools, which can include `add_repo`, `check_repo_access`, `list_repos`, and `register_repo_root`. Remove them with deny rules (Claude Code v2.1.301 or later):

```json
{
  "permissions": {
    "deny": [
      "mcp__Claude_Code_Remote",
      "mcp__claude-code-remote",
      "mcp__bf7c680d-5fdc-5ef4-b4a0-abadb619bf0a"
    ]
  }
}
```

Afterward, start a session on the environment and ask Claude to list its MCP tools. Claude Code takes denied tools out of Claude's context, so the answer won't include them.